A Claude Managed Agents session (beta) starts a mounted GitHub repository on its default branch unless told otherwise. To have the agent begin from a particular commit or a named branch, add `checkout` to the `github_repository` resource. Branches use `{"type": "branch", "name": "main"}`. This Python entry selects a commit, with the SHA filled in where `...` stands:

```python
{
    "type": "github_repository",
    "url": "https://github.com/org/repo",
    "checkout": {"type": "commit", "sha": "..."},
}
```